**`.github/CHARTER_TEMPLATE.mdx`**

`.github/CHARTER_TEMPLATE.mdx` is the file in the `modelcontextprotocol/modelcontextprotocol` GitHub repository that holds the charter template for Model Context Protocol (MCP) working groups and interest groups. An author whose group is already sponsored copies it into the group's charter file and replaces the placeholders with the group's own details. The destination is one of these paths, depending on the kind of group:

```
docs/community/working-groups/<name>.mdx
docs/community/interest-groups/<name>.mdx
```